The monthly recap in Claude is designed to leave out incognito chats, the temporary conversations that aren't saved to chat history or to Claude's memory. One exception concerns time. If a user has the monthly recap, Anthropic still records the time that the user has Claude open, and this applies during incognito chats too.